Working from a coworking space, Jamal starts his MCP debugging container with a quick `-p 6274:6274`. Later he realizes a second laptop on the same Wi-Fi can open the page.

With the MCP Inspector (v2) Docker image, the publish flag decides the exposure. A bare `-p 6274:6274` listens on every host interface, putting a process-spawning backend, and the page that discloses its token, on the whole network. Adding the loopback prefix limits it to his machine:

```
-p 127.0.0.1:6274:6274
```

The prefix belongs on every published port. If Jamal also publishes the MCP Apps listeners on `6275` and `6278`, those need it too:

```
-p 127.0.0.1:6275:6275
-p 127.0.0.1:6278:6278
```

He should stop the container and start it again with the loopback-only flags.